**Q: I thought Claude Code installs all of a plugin's dependencies automatically. Why did it skip the one that lives in a different marketplace?**

That's the default behavior. Claude Code doesn't install a dependency from a marketplace other than the declaring plugin's own, unless that marketplace has been allowlisted. The rule stops one marketplace from silently installing plugins from a source you haven't reviewed.

There is an exception: a dependency you already have installed and enabled at the same scope skips the allowlist check. So if `deploy-kit` needs `audit-logger` from `your-shared-marketplace`, install `audit-logger` yourself first, at the same scope. `deploy-kit` then installs with no change to any allowlist.